Midway through pricing a job, an estimator remembers that the shop's hourly labor figure changed and types the new number into the chat. Under the quote-build skill in the Claude for Manufacturing plugin, Claude does not use it. A rate typed into the current run is set aside: Claude says that the rate is not on file, does not repeat the number, and offers the onboarding skill's "update our labour rate."

That route saves the rate with a name and a date, and it holds for every quote after this one. The rule fits how the skill treats rates generally. They are resolved from an `MFG_*` variable first and then from the plant's stored rates, in a set order and no other, so a figure mentioned in passing is not among the places a rate can come from.